# Briefing: win/loss analysis in the competitive-brief skill

**What it is.** Win/loss analysis reveals why a company actually wins and loses deals. The `competitive-brief` skill in Anthropic's product-management plugin (knowledge-work-plugins repository) calls it "the most actionable competitive intelligence."

**Where the data comes from.** The skill names four sources. CRM notes from the sales team are available immediately but are biased. Customer interviews held shortly after the decision are the most valuable and the least biased. Churned customer surveys or exit interviews form a third source, and prospect surveys, used for lost deals, form a fourth.

**What to ask after a win.**

- What problem were you trying to solve?
- What alternatives did you evaluate? (The answer reveals the competitive set.)
- Why did you choose us over alternatives?
- What almost made you choose someone else?
- What would we need to lose for you to reconsider?

**What to ask after a loss.**

- What problem were you trying to solve?
- What did you end up choosing? Why?
- Where did our product fall short?
- What could we have done differently?
- Would you reconsider us in the future? Under what conditions?

**How it fits with ongoing monitoring.** Customer wins and losses, especially your own, are one of seven things the skill says to track as the competitive landscape moves over time. The other six are product launches and feature releases, which appear in changelogs, blog posts and press releases; changes to pricing and packaging; funding rounds and acquisitions; key hires and job postings, which signal strategic direction; analyst and review coverage; and partnership announcements.